The good-standing rule for `thinking` blocks (stored reasoning replayed from earlier turns) is scoped by the model that receives the request. It applies when the Claude API request goes to:

- Claude Fable and Claude Mythos models
- Claude Opus 5, Claude Opus 5.5 and Claude Opus 5.6
- Claude Sonnet 5.5 and Claude Sonnet 5.6
- Claude Haiku 5.5

On these targets, the API can leave out a block that another account produced when that account has lost its good standing. The request completes anyway, minus that reasoning.